**New to this: where in Claude Desktop do I tell it to use Google Cloud for Claude?**

Open the in-app configuration window, found under **Developer → Configure Third-Party Inference…**. In its **Connection** section, set **Inference provider** to **Vertex AI**. That's the former name of Google Cloud's Agent Platform, which hosts Claude Models on Google Cloud (Google managed). You then still have to complete the Vertex AI credentials card and add a model under Models. This manual route is meant for trying Claude Desktop on one device; an IT administrator usually deploys it to all devices, so check whether yours already has.